**Q: I've never pushed an Office add-in to a tenant before. The claude-for-msft-365-install plugin produced my `manifest.xml` for the Claude Office add-in. Where does that file go?**

It gets uploaded in the Microsoft 365 Admin Center, on the Integrated Apps page at `https://admin.cloud.microsoft/?#/Settings/IntegratedApps`. From there:

1. Choose **Upload custom apps**.
2. Set App type to **Office Add-in**.
3. For the upload method, pick **Upload manifest file (.xml) from device** and select `manifest.xml`.
4. On the Users screen, decide who is assigned the add-in.
5. Choose **Accept permissions**, then **Finish deployment**.

The file you upload is the customized manifest that points the add-in at your own cloud or gateway instead of Anthropic's API.